Research "worthy of a $1M+ investment decision" is the standard that Claude is asked to meet when it finishes an equity research initiation report with Anthropic's initiating-coverage skill. The phrase describes institutional-quality work, and it forms the last line of the Task 5 (Report Assembly) workflow in the equity-research plugin of the anthropics/financial-services GitHub repository. The repository's README states that its agents do not make investment recommendations and that every output is staged for human sign-off.